**`NOT_EXECUTED`: the reply for calls after a failure**

`NOT_EXECUTED` is a Python constant name for the halt text used with Claude Platform's computer use toolset, `computer_toolset_20260801`. It applies to batch actions, turns in which Claude requests several computer actions. After one of them fails, each `tool_use` block remaining in the batch is left unrun and receives a `tool_result` containing this text, flagged with `is_error`:

```python
NOT_EXECUTED = "Not executed: an earlier computer action in this turn failed."


def skipped_result(block):
    return {
        "type": "tool_result",
        "tool_use_id": block.id,
        "toolset_name": "computer",
        "content": NOT_EXECUTED,
        "is_error": True,
    }
```